# Worked example: restarts that cut off a Claude Code self-hosted orchestrator

A platform team runs a Claude Code self-hosted environment, a public beta feature of Team and Enterprise plans. Its orchestrator calls a `spawn-runner` hook to start runners on demand. The team has raised `--hook-timeout` to 120 seconds and wants restarts to stop interrupting hooks.

**The drain.** `--shutdown-drain-sec` (Claude Code v2.1.299 or later) is the time running hooks get after `SIGTERM`. Its minimum is the hook timeout plus 10 seconds, so that a hook begun right before the signal can finish: 120 + 10 = 130.

**The stop timeout.** The process supervisor must wait at least 15 seconds longer than the drain: 130 + 15 = 145. The team confirms this against the startup log line containing `shutdown drain:`.

**The signal, on the systemd host.** The restart script sends its own `SIGTERM` in addition to systemd's. The team removes it, because a second `SIGTERM` cuts the drain short. The unit also uses the default `KillMode=control-group`, which signals the hooks too and can kill one before it submits its workload. This team's hook hands its workload to a platform and exits, so the team runs the orchestrator as the unit's main process with `KillMode=mixed`, which sends `SIGTERM` to that process alone. Had the hook launched runners inside the same unit, `mixed` would leave them without `SIGTERM` until systemd sent `SIGKILL`, skipping session draining and the `post-session` hook.

**Unplanned restarts, on Kubernetes.** A second deployment uses `--health-host 127.0.0.1`, which serves health endpoints on loopback only. Its `tcpSocket` liveness probe fails, so Kubernetes restarts the container. The fix, which applies equally to `httpGet` probes, is an `exec` probe:

```yaml
livenessProbe:
  exec:
    command: ["curl", "-fsS", "--noproxy", "*", "127.0.0.1:8080/healthz"]
```

It needs `curl` in the image, uses the default `--health-port` of `8080`, and ignores `http_proxy` thanks to `--noproxy "*"`.